Daily is the minimum cadence for verifying your organization's Access Transparency transparency log (beta), and an hourly schedule is a reasonable choice. The runs only add up to a statement about history if something carries over between them. Otherwise each one says just that the log is consistent today, and not that it has stayed consistent since you began watching. What must carry over, in durable storage, is the last checkpoint you verified: the signed commitment to the log's entries at that point.